# Questions about trend history on a Claude for Manufacturing dashboard

These answers describe the live-dashboard rules of Claude for Manufacturing, a reference plugin that is not actively maintained.

**Why does a brand-new dashboard already show past days?**
When the exports available to the first run cover several production days, that run stores one record per day. The practice is called back-fill, and it lets the trend open with history.

**Which days count as complete?**
A day qualifies when three exports (planning, production output and downtime) each contain it and each export's window runs beyond the end of that day. Anything less is written as `data_complete: false` with the gaps named, so the day reads as a gap and is not mistaken for a low day.

**Will later runs back-fill too?**
No. Back-fill happens a single time, on the run that creates the dashboard. Afterwards each run writes its own production day, and re-running an earlier day replaces that day's record by key.

**What appears when there is no history at all?**
The trend panel carries a sentence: *"First run: no stored history yet. The trend starts tomorrow."* Week-over-week is skipped instead of being displayed empty.

**Can a trend point be traced to its calculation?**
Yes. Every number on the page, trend points and header counts included, is printed from a computation listed in the figures block, and every count comes with an example row.

**Does the rest of the page follow the plugin's usual rules?**
It does. The house style holds with no new palette, and the freshness banner leads the page rather than sitting in a footnote. Only a safety-flagged record or a blocked safety status may be placed above the banner.